Having just added a search advertising plugin to Claude, a hotel's revenue manager named Oluwaseun is unsure what comes next. None of the hotel's ad accounts are linked yet, and he wants to get from a fresh install to a real answer about his campaigns.

Windsor.ai for Search Ads, the plugin made by Windsor.ai, includes a skill for exactly this stage: `search-ads-get-started`. Its stated job is to set up the plugin and get to a first answer. It covers signing in to the Windsor.ai search ads MCP server, the server through which the plugin reaches the ad data. It also covers connecting Google Ads, Microsoft Ads (Bing Ads) or Yahoo! JAPAN Ads accounts. Reconnecting is part of the same skill, so Oluwaseun would return to it if an account later needed to be linked again.